**My logging middleware reads `input_transformations` from every Claude API response, but the field is missing on token counting calls. I do send the thinking-binding header. Is that a bug?**

It's expected. Token counting on the Claude API returns no `input_transformations` array, even though it accepts `prefix_mismatch_behavior` under `anthropic-beta: thinking-binding-controls-2026-08-01`. A count therefore doesn't list which thinking blocks were dropped or why.

That list comes from the Messages API. With the beta header, a response from a model that supports thinking carries the array beside `usage`, and its entries look like this:

```json
{
  "type": "thinking_dropped",
  "path": "messages.1.content.0",
  "reason": "prefix_binding_mismatch"
}
```

Here `prefix_binding_mismatch` means that the content before the block changed after Claude produced it. Let your middleware skip the field on count responses and read it from Messages responses.